A dashboard that counts tool calls and outgoing thread messages in Claude Managed Agents (beta) will miss every time the primary thread asks its advisor model for guidance. Delegating a task to a subagent shows up on the primary stream as `agent.thread_message_sent`, but a consultation produces no such event, and it produces no `agent.tool_use` event either. This is how advisor consultations behave, not a sign that events were dropped.